**Strict mode's grammar when tools are deferred**

Strict mode for tools in the Claude API relies on a grammar that the API compiles. On Claude 5.5 and earlier models, that grammar builds from the full list of tools, which includes those marked `defer_loading: true` for on-demand loading through tool search. As a result, combining `defer_loading` with strict mode doesn't make the API recompile the grammar on those models.